**Gateway tokens for Claude for M365 and what they can reach**

A user's gateway token authorizes requests to the LLM gateway behind the Claude for M365 Office add-ins. The add-in itself calls only the endpoints listed for its API format, such as `POST /v1/messages` and `GET /v1/models` for `anthropic`. The token can reach further if the gateway forwards other paths: it can call the Anthropic API's file and batch endpoints, for instance, with the gateway's provider credential. Two measures limit this. Give the gateway a provider credential from a workspace, account, or project used only for that gateway, and expose only the listed endpoints to users' tokens.